Elicitation in the 2025-06-18 Model Context Protocol (MCP) specification is a mechanism for gathering non-sensitive information from users through structured, in-band requests, most commonly pictured as a form that the MCP client renders. Proposal SEP-1036, created on 2025-07-22, described it this way and marked its limit. API keys, passwords and other credentials must never transit through intermediary systems, and the proposal calls requesting API keys through in-band, form-style elicitation an insecure practice. SEP-1036 introduced URL mode elicitation to close this gap.